The agent teams pattern, where a coordinator runs autonomous worker agents called teammates, has independence of subtasks as its critical requirement, according to Anthropic. Teammates can't easily share intermediate findings. If one teammate's work affects another's, neither is aware, and their outputs may conflict. Completion detection is also harder: teammates work for variable durations, so the coordinator must handle partial completion.